**Which `Variant` fields are mandatory in hillclimb/v2?**

Only `id`. A variant is one version of the thing under evaluation in a hillclimb eval report, and its entry in the `variants` array of `state.json` needs a string identifier such as `"baseline"` or `"v1"`. Ten further fields exist, and you can omit any of them: `label`, `description`, `target`, `change_rationale`, `diffs`, `model`, `suspicious`, `errors`, `metrics` and `paired`. The renderer that builds `report.html` displays what it finds and hides what is missing, so both of these entries are valid:

```json
{
  "variants": [
    { "id": "baseline" },
    { "id": "v1", "label": "Shorter prompt", "description": "Removes the redundant examples" }
  ]
}
```